A developer may want Claude to have a specialized guide, a runnable validation script and a database schema all in one package. Each has a category on Claude Platform. Extra Markdown guidance (`FORMS.md`, `REFERENCE.md`) counts as instructions. Executable scripts (`fill_form.py`, `validate.py`) count as code. Schemas, API documentation, templates and examples count as resources. Those are the three kinds of additional material that can be bundled next to `SKILL.md` in an Agent Skill.